The root entry (`@anthropic-ai/claude-agent-sdk`) and the `/core` entry (`@anthropic-ai/claude-agent-sdk/core`) of the TypeScript Agent SDK are separate bundles. A given process should import from one or the other, not both. Loading both gives the process two copies of the Agent SDK's classes and state. This mix is what to avoid:

```typescript
// Don't combine these in one process
import { query } from "@anthropic-ai/claude-agent-sdk/core";
import { getSessionMessages } from "@anthropic-ai/claude-agent-sdk";
```